Whenever a franchise joins a car-wash chain, a provisioning script on Claude Platform on AWS hooks the franchise's new workspace into the shared monitoring export. It first checks who is already attached, and it detaches franchises that leave.

The export is a telemetry destination, and the script touches three routes. `GET /v1/organizations/telemetry_destinations/{id}/workspaces` lists the destination's workspaces and requires `ListAccountTelemetryDestinationWorkspaces`, which is account-scoped and needs `Resource: "*"`. `POST /v1/organizations/telemetry_destinations/{id}/workspaces/{workspace_id}` adds a workspace and requires `AddTelemetryDestinationWorkspace`. `DELETE` on that same path removes one and requires `RemoveTelemetryDestinationWorkspace`.

The add and remove IAM actions differ from the list action in scope: they apply to the workspace in the route. They also work only when the destination's **Workspaces** option is **Selected**. For a destination with an **All except** list, the script would need `UpdateAccountTelemetryDestination` instead.